**Python snippet for copying a file before Claude edits it**

*Need a small backup function for my text editor tool handler. Repeated backups of the same file shouldn't overwrite each other.*

Prefix each copy with a UUID. This Python helper is meant to run before your application applies an edit requested through Claude's text editor tool (`str_replace_based_edit_tool`):

```python
import os
import shutil
import uuid

def backup_file(file_path, backup_dir):
    """Create a backup of a file before editing."""
    # Keep backup_dir outside the directories that Claude can edit
    backup_name = f"{uuid.uuid4()}-{os.path.basename(file_path)}"
    if os.path.exists(file_path):
        return shutil.copy(file_path, os.path.join(backup_dir, backup_name))
    return None
```

The name joins `uuid.uuid4()` to the file's base name, so every backup gets a unique name. When the file exists, the function returns the result of `shutil.copy` into `backup_dir`. When there is nothing at `file_path`, it returns `None`. Choose a `backup_dir` that Claude cannot edit.